**Q: Am I right that Netomi's ADX runtime changes layout and offers too, and isn't limited to swapping text?**

Yes. Netomi rethought the architecture of ADX, its Agentic Digital Experience product, around three new technologies that work together, and the first is its stream-based agentic runtime. As Founder and CEO Puneet Mehta describes it, the runtime keeps interpreting the scene: what the customer is doing, which elements are on screen, and how those relate to one another. That continuous reading is what lets it adapt content, offers and layout together as circumstances change.